**Q: We've been calling Claude Sonnet 4.5 through a regional endpoint on Google Cloud. I figured Claude Sonnet 5.6 would be at the same address. Is it?**

It isn't. On Claude Models on Google Cloud (Google managed), Claude Sonnet 5.6 is not served from regional endpoints. Send your requests to a global endpoint or a multi-region endpoint instead.

So updating the model in your configuration is only part of the job if you currently use a regional endpoint: the endpoint has to change too. This check belongs in any migration to Claude Sonnet 5.6 that starts from Claude Sonnet 4.6, Claude Sonnet 4.5, Claude Sonnet 4 or Claude Haiku 4.5.